**Q: Am I right that I can offer `computer_batch` and the normal computer tool to Claude at the same time?**

Yes. Batch tools are your own custom tool definitions, so they stack cleanly with the standard computer or browser tools. Anthropic's advice in its May 13, 2026 computer and browser use article is to keep both available and let the model choose. Its updated reference implementation exposes `computer_batch` and `browser_batch` alongside the standard tools. Each accepts a list of sub-actions and executes them in a single tool call. For example, a click, some typing and a key press can go out as one `computer_batch` call instead of three separate turns. Anthropic listed batch tools as experimental, not as a blanket recommendation.